**Where a Claude Code skill keeps guides, samples, executables and templates**

A skill in a Claude Code plugin may need several kinds of supporting material, and each kind can have its own folder. Long guides, read only when needed, go in `references/`. Samples meant to be copied and pasted go in `examples/`. Runnable files like `run-tests.sh` belong in `scripts/`, while templates and configurations like `test-template.json` belong in `assets/`. An overview in `SKILL.md` tells when each resource applies. The plugin-structure skill in Anthropic's plugin-dev plugin (anthropics/claude-plugins-official) calls this arrangement "Skill with Rich Resources".